**Showing notes that are already formatted**

Priya maintains a command-line tool and writes her release notes with headings, bullet lists and quotes. She wants her Claude Code mod to show them in a pane, a sidebar or framed region that the mod draws in, and she has begun restyling every line by hand with separate bold and plain pieces.

A mod builds its interface from elements, and the one made for content that is already formatted is `Markdown`. It formats text the same way Claude's replies are formatted, so her notes can go in as they are. The content belongs in the `text` prop, not in `children`, which is where a `Text` element takes its string. In JavaScript:

```javascript
Markdown({
  text: '## Release notes\n\nThis build has **two** fixes and one `flag`:\n\n- Faster start\n- Fewer prompts\n\n> Quoted text',
})
```